Quillit, a Civicom product for qualitative market researchers, processes more interview data simultaneously because of Claude's expanded context window, according to Anthropic's case study. A context window is the amount of material a model can take in at one time. The case study lists this among Quillit's results with Claude and gives no window size or model version for the point.